**Dropped events in organization webhooks**

A dropped event is one that Anthropic has stopped trying to deliver to an organization webhook endpoint, the URL registered for events about your organization (Claude API, beta). It happens after a sequence of failures: the first delivery fails, Anthropic retries a few times over the next few minutes, and none of those attempts succeeds. Because the retries end so soon, even a short outage of your endpoint can lose events.